A procurement-software vendor deploys the same supplier-research agent for customers on different clouds. The team wants old tool output trimmed automatically and needs to know whether they must write their own trimming code for some deployments.

Context editing, which selectively clears content from a growing conversation, is available in beta on each of these platforms:

- Claude API
- Amazon Bedrock, including bedrock-runtime
- Claude Platform on AWS
- Claude Models on Google Cloud, both Anthropic managed and Google managed
- Microsoft Foundry

For the supplier-research agent, the relevant strategy is tool result clearing, `clear_tool_uses_20250919`, which removes older tool results once context grows beyond a configured threshold. The other server-side strategy, `clear_thinking_20251015`, manages thinking blocks from earlier turns. The feature's beta header is `context-management-2025-06-27`, and the team should treat it as beta on every platform listed.